`IP validation failed: <ip> is not a private address` is an error from mcp-proxy, the proxy in an Anthropic MCP tunnel. It means the upstream MCP server resolves to an address outside RFC1918 private space, such as `127.0.0.1` or a public IP. The `/create-docker-mcp-tunnel` command offers two fixes: run the upstream as a Compose service on the proxy's network, or set `upstream.allowed_ips` narrowly and deliberately. It warns against `0.0.0.0/0` outside local testing.